**Our handler assumes that once any thread hits the spend cap, the whole Claude Managed Agents session reports `budget_reached`. Safe assumption for multiagent sessions?**

Not safe. A pending tool ask, meaning a thread waiting on your side for a tool confirmation or result, outranks the cap. When one thread is at `requires_action` and another is at `budget_reached`, the session-level report is `requires_action`.

Have your handler answer that ask as it normally would. The budget doesn't block settle events, the ones that resolve work already in progress, such as `user.tool_confirmation` and `user.custom_tool_result`. Answering does not lift the budget pause on the other thread, however. Work paused at the cap resumes only when you change or remove the session's budget.